**Q: Am I right that Nutrient DWS for Claude Desktop authenticates through the browser, and that this happens when it first calls the API?**

That's right. The Nutrient DWS extension, which handles document processing from Claude Desktop, uses OAuth and opens a browser for it. The trigger is the first request that uses the Nutrient API. Note the condition: the browser step is tied to a request that involves the Nutrient API, so the first such request is the moment to expect it. If a browser window appears while you are working with Nutrient DWS in Claude Desktop and you have just made your first request of that kind, it is the OAuth flow starting.